**The `RTMS_` connection-tuning variables in the Zoom plugin**

The `RTMS_` variables below are the seven connection-tuning environment variables named in the RTMS reference of the partner-built Zoom plugin for Claude (anthropics/knowledge-work-plugins). All seven are optional. The reference lists them under the heading "Connection tuning (optional)", apart from the standard `.env` credential keys for Zoom RTMS.

```
RTMS_CONNECTION_TIMEOUT_MS
RTMS_CONNECTION_MAX_ATTEMPTS
RTMS_CONNECTION_RETRY_DELAY_MS
RTMS_RECONNECT_MAX_ATTEMPTS
RTMS_RECONNECT_BASE_DELAY_MS
RTMS_KEEPALIVE_INTERVAL_MS
RTMS_KEEPALIVE_TIMEOUT_MS
```